The owner of a bicycle repair shop emails the maker of a service-scheduling app: "I already pay for Claude every month, so why can't I connect my account and cover my own usage?" The shop has a Claude subscription and no Claude API access of its own.

The app uses Linked billing, a beta feature of Claude Platform OAuth that bills Claude API requests to a customer's Claude organization. A customer is eligible only if its organization pays Anthropic directly for API usage, through prepaid credits or invoiced billing. An organization that has only a Claude subscription, with no API access of its own, isn't eligible and can't link the app.

To keep serving the shop, the developer sends its requests as ones the app pays for, with `bill_to` set to `self` or with no `billing_policy` in the body.